Reviewing a colleague's pull request, a platform engineer at an online bookshop needs to know which fields can be written in a Terraform block that reads a Slack workspace's Claude settings, and which are only returned. The block uses `anthropic_beta_claude_tag_slack_workspace`, a data source of the Anthropic Terraform provider.

Its schema has four optional arguments: `betas` (extra `anthropic-beta` header values), `find_one_by` (a lookup by Slack's identifier), `id` (the workspace's identifier) and `include_inherited` (whether `settings` takes the organization's Slack defaults into account).

Five attributes are read-only: `created_at`, `settings`, `slack`, `sources` and `updated_at`. The engineer can therefore accept any of the four arguments in the block, and should expect the five attributes only to be read. The provider is beta pre-release software, and breaking changes may require updates to a configuration.